**Whom to ask for an `sk-ant-admin...` key**

You're building a tool that calls the Admin API to manage members and workspaces in a Claude Console organization, and you want a key beginning with `sk-ant-admin...`. Members with the `user`, `claude_code_user`, `developer` or `billing` role can't create it, even though `developer` includes permission to manage API keys. That credential is a Console Admin API key, and only a member who holds the `admin` organization role can create it.